**Q: I added `inferenceCredentialKind: "interactive"` to our managed profile, yet Claude Desktop still reports `no credential configured for provider "gateway"`, and the message includes `bootstrap response failed validation`. Why is my key ignored?**

Your Claude Desktop on third-party (3P) setup gets its configuration from a bootstrap server, and in that case a copy of the key in the managed profile has no effect. The extra text `bootstrap response failed validation` identifies this case.

Change the bootstrap server so its response returns `inferenceCredentialKind: "interactive"`, then quit and reopen Claude Desktop. One exception applies: a Claude apps gateway is a bootstrap server that sets the connection keys in its response itself, so you can't add the key there. It needs an upgrade of the gateway or of Claude Desktop instead.